**Did last month's click already cover this?**

At a car-sharing company, an Organization Admin accepted terms in the Claude Console last month so that one workspace could write to the company's bucket. Now the developer of a pricing tool, still on Anthropic-managed storage, wants to use the company's own encryption key and drafts an access request.

The request is unnecessary. On Claude Platform, accepting the EFS and Enterprise Data Controls terms gives an organization both Enterprise Frontier Safeguards (EFS, Zero Data Retention in beta) and Enterprise Data Controls. The latter lets it use a customer-managed key or turn off Anthropic Human Review on Anthropic-managed storage.

An Organization Admin accepts from the Programs page once Anthropic confirms eligibility. Accepting gives access to EFS only to organizations that don't process protected health information (PHI), and a Business Associate Agreement doesn't change that.